A tax manager wants a particular cost basis method in TRES Finance and gives Claude Code the name she uses for it. The update fails because the API doesn't accept that value for the setting.

The tres-settings-management skill of the TRES Finance plugin lists this as an invalid enum value error. An enum is a field type that accepts only a fixed set of values, as `costBasisStrategy` does with values such as `FIFO` and `LIFO`. According to the skill, the error means a wrong value was given for a setting, and the resolution is to use `introspect`, the MCP tool that discovers fields and types in the TRES MCP GraphQL API, on the enum type to show the valid options. She can then pick an accepted value. Because `costBasisStrategy` is flagged as high-risk, Claude also warns her and asks for approval before changing it.